**I assumed any Claude model ID would be accepted when creating a dream. Is there actually an allowlist?**

There is a defined set. Dreams, which have Claude review past sessions and reorganize an agent's memory store, are a research preview feature of the Managed Agents API on the Claude API and run on select models only. Thirteen are supported:

- Claude Fable 5.2, Claude Fable 5.1 and Claude Fable 5
- Claude Opus 5.6, Claude Opus 5.5, Claude Opus 5, Claude Opus 4.8 and Claude Opus 4.7
- Claude Sonnet 5.6, Claude Sonnet 5.5, Claude Sonnet 5 and Claude Sonnet 4.6
- Claude Haiku 5.5

Pick one from this list for the `model` value, for example `claude-fable-5-2`.